At Farid's company, Claude is reached through AWS, and his scripts hold AWS credentials. His task is to read one of Anthropic's lists of qualifying organizations, but the command a friend shared uses an Anthropic API key.

Claude Platform on AWS has its own form of Get Eligibility List, the beta endpoint that reads one version of the list of organizations meeting an Anthropic policy's definition. The host includes the AWS region, and curl signs the request with `--aws-sigv4` and `--user`:

```bash
curl https://aws-external-anthropic.$AWS_REGION.api.aws/v1/user_profiles/eligibility_lists/$ELIGIBILITY_LIST_ID \
    -H 'anthropic-version: 2026-10-21' \
    -H 'anthropic-beta: platform-efs-attestation-2026-11-05' \
    --aws-sigv4 "aws:amz:$AWS_REGION:aws-external-anthropic" \
    --user "$AWS_ACCESS_KEY_ID:$AWS_SECRET_ACCESS_KEY" \
    -H "x-amz-security-token: $AWS_SESSION_TOKEN" \
    -H "anthropic-workspace-id: $ANTHROPIC_AWS_WORKSPACE_ID"
```

The session token goes in `x-amz-security-token` and the workspace ID in `anthropic-workspace-id`. Farid sets `ELIGIBILITY_LIST_ID` to the version's `elst_...` ID. The call is available only to platforms that Anthropic has approved for this.